An architecture firm is on a seat-based Claude Enterprise plan. Its IT administrator builds an internal panel meant to show everything the firm's use of Claude amounts to, and the totals look narrower than she expected.

The panel reads the Usage and Cost Analytics API. On a seat-based Claude Enterprise plan, both of its endpoints reflect usage credits only:

```
GET /v1/organizations/analytics/usage
GET /v1/organizations/analytics/cost
```

Switching from one endpoint to the other won't widen the picture, because the limit applies equally to the token counts from `/usage` and the cent amounts from `/cost`. She relabels the panel as usage credits so that partners don't read it as the full account. A separate restriction also affects her layout: a Claude Enterprise organization can't split these reports by API key, workspace or service tier.